A freelance web developer, Amara, was given a proxy address and key by one client. She wants them used in that client's repository only, and she worries about pushing the key by accident.

In Claude Code, `.claude/settings.local.json` applies to a single project, so the client's LLM gateway variables belong in its `env` block:

```json
{
  "env": {
    "ANTHROPIC_BASE_URL": "https://llm-gateway.example.com",
    "ANTHROPIC_AUTH_TOKEN": "sk-gateway-key"
  }
}
```

How the file gets created matters. When Claude Code itself saves a setting there, it adds the file to her global gitignore. If Amara writes the file by hand, or asks Claude to write it, she has to add it to her gitignore herself first so the credential isn't committed. The similarly named `.claude/settings.json` is committed and shared, so it is the wrong place for a credential.